Kwame supports the laptops at a publishing house. An editor has asked for Claude to be able to open web pages from the desktop app, and he needs the exact steps to switch that on.

Anthropic's Claude changelog of Sep 17, 2026 gives two routes for enabling the built-in browser in Claude Desktop on third-party (3P), the version that sends model inference through a provider the organization configures.

The first route is the managed configuration. Kwame sets `builtinBrowserEnabled` to `true` there and then restarts Claude Desktop. The restart is part of the instruction.

The second route is the Enterprise Admin Console, where he can turn the browser on instead. This option applies if the organization manages the app in that console.

One of these steps is necessary because the built-in browser is off by default.